`domain_claim_cancelled` (the `DomainClaimCancelled` object) is an activity type returned by `GET /v1/compliance/activities` in the Claude Compliance API. It records that a pending domain claim was cancelled before it took effect. As a result, the personal accounts on the claimed domains will no longer be migrated or deactivated at the claim's deadline. The `domain_claim_id` string identifies which claim was cancelled, in a form such as "dclm_01Ab...".